**When Remote Control has no saved login token to renew with**

Sometimes the problem with a Remote Control connection in Claude Code is a missing claude.ai login token rather than a rejected one. Without a saved token, the connection's short-lived credential can't be renewed, and Claude Code writes a `Remote Control disconnected` line that asks you to run `/login`. A token that was absent at the time the credential came due for renewal is reported as `OAuth token unavailable`. Finding no saved token to renew with is reported as `JWT refresh failed: no OAuth token`.